**Decision guide: four choices when designing a Python MCP server**

Anthropic's mcp-builder skill includes a guide to building MCP servers in Python with FastMCP, the framework in the official MCP Python SDK. Its advice settles four design questions.

**Should this be a resource or a tool?** A resource exposes data at an address built from a URI template. Choose one when the data is static or semi-static and a simple parameter is enough to locate it. Choose a tool when the operation is complex and carries validation and business logic.

**How much should one tool do?** The Strategic Design items in the guide's quality checklist ask that tools enable complete workflows instead of merely wrapping API endpoints. They also ask that tool names reflect the natural way a task divides into parts.

**What should the tool return?** A string is not the only option.

| Return type | What the guide says |
|---|---|
| `TypedDict` | For structured returns; FastMCP handles serialization |
| Pydantic `BaseModel` | For complex validation; the schema is generated automatically |

The `TypedDict` case looks like this:

```python
class UserData(TypedDict):
    id: str
    name: str
    email: str

@mcp.tool()
async def get_user_typed(user_id: str) -> UserData:
    return {"id": user_id, "name": "John Doe", "email": "john@example.com"}
```

**Where will the server run?** This determines the transport, the channel through which clients reach the server. If it is a command-line tool, a local integration or something executed as a subprocess, use stdio. If it is a web service, needs remote access or serves multiple clients, use Streamable HTTP.